Four organizations shared one listing on the Code with Claude agenda. Spruik Co. was represented by Rye Smith, HaemoLink by Sumeet Doshi, Determinant, Inc. by Yuta Hayashi, and Anthropic by Jason Bigman. These four people were the named participants in a session about how the things built with Claude differ from region to region, titled "Same model, three different worlds: Japan, India, Australia".